A wedding planning startup has two prototypes that must open vendor links sent by couples. One calls the Messages API directly, and the other runs on Managed Agents. Oddly, the second already reads pages though nobody configured that, while the first cannot.

Both prototypes rely on the web fetch tool, which retrieves full content from webpages and PDF documents, and setup differs by product. In Managed Agents, web fetch belongs to the agent toolset and is on by default once that toolset is added. In the Messages API, the developer adds a `web_fetch` entry to the request's `tools`:

```json
{
  "tools": [
    {
      "type": "web_fetch_20250910",
      "name": "web_fetch",
      "max_uses": 5,
      "citations": { "enabled": true }
    }
  ]
}
```

That Messages API entry carries the tool's settings, such as `max_uses`, domain lists, `citations` and `max_content_tokens`.